A clinic coordinator dreads the weeks when one group of law students leaves, another arrives and open cases change hands. He asks how the plugin could know when that period comes and where to find the procedures newcomers must learn.

Two entries in the practice profile hold that information. The profile is the CLAUDE.md file written by the `cold-start-interview` skill of the legal-clinic plugin in Anthropic's claude-for-legal repository.

**Semester** records when students turn over. This lets `/ramp`, which onboards a new cohort, know when it will be needed, and lets `/semester-handoff`, which builds per-case transition memos for the incoming cohort, know when it will be triggered.

**Handbook path** records where the ingested clinic handbook lives, so that `/ramp` can read it.

Both are written when the supervising professor runs `/legal-clinic:cold-start-interview`.